**Finding `projectId` values and confirming access**

A user who needs to confirm that an AI agent can reach TestDino, and who wants the `projectId` values for later prompts, should expect one response to cover both. That response also reports the user's identity and the scope of the connector. It comes from asking the agent to call `health` on the TestDino MCP server, with the prompt given in the TestDino Plugins README:

```text
Use the TestDino connector. Call health and tell me which projects I have access to.
```